One script in a benchmark suite for single-board computers, `primes.py`, refuses to start because of a syntax error. The suite's maintainer wants Claude to open the file itself, and she works in Python. The Claude API's text editor tool lets Claude view and modify files, and the Anthropic Python SDK enables it through the Messages API:

```python
import anthropic

client = anthropic.Anthropic()

response = client.messages.create(
    model="claude-opus-5-6",
    max_tokens=1024,
    tools=[
        {
            "type": "text_editor_20250728",
            "name": "str_replace_based_edit_tool",
            "max_characters": 10000,
        }
    ],
    messages=[
        {
            "role": "user",
            "content": "primes.py stops with a syntax error. Please fix it.",
        }
    ],
)

print(response)
```

The `messages` list holds her request. `max_characters` is optional, controls truncation of large files and needs `text_editor_20250728` or later. This call only opens the exchange: the tool is client-side, so her code runs the command in the returned `tool_use` content block and sends the result back.